**Q: How do I look up my organization's connector requests with the Rust SDK? Does each one have a request ID?**

The path addresses a connector request by `directory_connector_id`, not by a request ID segment. The beta accessor in the Anthropic Rust SDK is `client.beta().organization().connector_requests()`, and it has two methods for reading.

`retrieve(ConnectorRequestRetrieveParams)` sends `GET /v1/organizations/connector_requests/{directory_connector_id}` and returns a single `BetaConnectorRequest`. `list(ConnectorRequestListParams)` sends `GET /v1/organizations/connector_requests` and returns `Page<BetaConnectorRequest>`. The segment name differs from the one in the connectors path, `/v1/organizations/connectors/{connector_id}`.

```rust
// params: ConnectorRequestListParams
// returns Page<BetaConnectorRequest>
client.beta().organization().connector_requests().list(params).await
```